`data_residency` is the object in Claude Platform's Admin API that carries a workspace's inference geo settings. It goes in a Create Workspace or Update Workspace request and contains two fields: `allowed_inference_geos`, which restricts the geographies the workspace can use for inference, and `default_inference_geo`, the fallback for requests that omit `inference_geo`. In an update, any field left out keeps its existing value.

```json
{
  "data_residency": {
    "allowed_inference_geos": ["us"],
    "default_inference_geo": "us"
  }
}
```